Case-set auditing at scale uses three tiers. Tier 1 runs programmatic checks over the full set. Tier 2 is a close read of a stratified sample. Tier 3 is a per-case LLM auditor, one model call per case. The tiers exist because a Claude API eval's harness and grader are code that can be read end to end, while its case set may hold hundreds of items that should not all be read inline.